Protected health information, abbreviated PHI, doesn't belong in the details you record about an end customer when attributing Claude API requests to them. Leave it out of everything you send to `POST /v1/user_profiles`, whichever field you are filling in. The reason is the service's status: the user profiles API is not HIPAA-eligible.